The "Project" and "Cost code" columns are blank from top to bottom in a freight broker's new Claude spend viewer, although the amounts look sensible.

When every row of a Usage and Cost Analytics API report lacks these values, two causes are worth checking. Reports by project and project tag are in beta, with the header `analytics-usage-cost-2026-08-24`.

The request may not group by the dimension. `claude_project_id` is `null` on all rows unless the request groups by it, and `tags` is `null` on all rows unless the request groups by a tag. Each column needs its own grouping.

Alternatively, the viewer's code may read the tag value under a different spelling from the stored one. Rows show the tag key as it's stored, so the lookup has to use that spelling.